Subscribers to a coffee roaster's monthly box depend on an agent that plans shipments. Its developer hears about pauses already but finds every other kind of trouble only when a customer complains.

Claude Managed Agents (beta) offers more webhooks than `session.status_idled`, which covers sessions going idle. The roaster can subscribe to these as well:

| Webhooks | What they report |
| --- | --- |
| `session.budget_reached`, `session.status_terminated` | Sessions that reach a budget or terminate |
| `deployment_run.failed`, `deployment.paused` | Scheduled runs that fail to start a session |
| `vault_credential.refresh_failed` | MCP OAuth credentials that cannot refresh |

The deployment pair matters for a monthly schedule, because it covers runs where no session starts. The credential webhook applies when the agent reaches an MCP server with OAuth credentials. Verify the signature on each delivery, and keep listing sessions on a schedule, because a delivery can be missed.